Lena, an identity administrator, keeps hearing that developers lose access to their team's cloud account partway through a session. She traces it to the company's identity provider (IdP), which leaves group membership out of token refreshes but does return the groups claim from its userinfo endpoint.

The Claude apps gateway rereads a developer's groups at every token refresh, so a refresh without groups leaves the developer with none. That matters when upstreams, the inference destinations in `gateway.yaml`, use `groups` lists to admit only certain IdP groups, a feature requiring Claude Code v2.1.314 or later on every gateway replica.

The setting that fits is `oidc.userinfo_fallback`. Set to `true` in `gateway.yaml`, it makes the gateway fill in the developer's groups from the userinfo endpoint. Two conditions apply: that endpoint must return the groups claim, and `oidc.google_groups` must not be set. Lena confirms both before changing the file.